While proofreading a task list bound for a widely shared ticket, an in-house attorney notices that two words in one bullet give away what the legal team is worried about. The task is needed, but the wording reveals the reasoning behind it.

The launch-review skill of the product-legal plugin, in Anthropic's claude-for-legal GitHub repository, has a rule for this. Along with its privileged memo, the skill produces a redacted, non-privileged comment for the tracker, which lists conditions as instructions and contains no legal reasoning. If a condition's phrasing would leak the underlying legal theory, the skill tells Claude to rewrite it as the action.

Its example replaces "retaliation risk" with "route to GC before term date." The team still learns what to do, with an owner and a deadline attached, while the risk rationale stays in the memo, which goes only to people inside the privilege circle.